**Permission modes and workflow approval in Claude Code**

The permission mode decides whether Claude Code asks you to approve a dynamic workflow, a script that runs many subagents. Manual and accept edits modes prompt on every run, unless you selected **Yes, and don't ask again** for that workflow in the project. Bypass permissions mode never prompts, and the run begins immediately. Auto mode prompts on the first launch only: any **Yes** stores consent in your user settings, and later launches go ahead unprompted. With ultracode on (the setting that has Claude plan a workflow for each substantive task), auto mode skips the prompt entirely.